**Picking an amount when the organization pays below list price**

An organization with a negotiated discount should know that the per-app amount it enters won't track its invoice. If it enters $1,000 USD, refusals can start while the real charges are still under $1,000 USD. The reason is that tokens and web search fees are counted at list prices, with the discount not yet applied. The setting in question is the app's spend cap in Linked billing, the Claude Platform beta through which an app bills requests to a customer.